alphaXiv, according to its Claude marketplace listing, provides fast retrieval tools that work across the millions of papers in the arXiv corpus. The listing names two kinds of retrieval, keyword search and embedding search, and says that the tools cover both. It states the purpose in one sentence: "Give your agent context on the latest research papers."